**What does "legacy" mean for Claude's Usage and Cost API, and which endpoints does it cover? Our org is on Claude Enterprise, if that matters.**

It matters a lot. The Usage and Cost API is the older reporting interface, made up of two endpoints: `/v1/organizations/usage_report/messages` for usage reports and `/v1/organizations/cost_report` for cost reports. It carries the legacy label but remains supported for Claude Console organizations. Claude Enterprise organizations cannot call either endpoint, so your org is excluded. Your route is the Usage and Cost Analytics API, currently in beta, which you call with an Analytics API key. A team in a Claude Console organization can keep using the two legacy endpoints, although new integrations there should also go to the Analytics API.